Fast mode for Claude Fable 5.2 is enabled differently depending on the cloud platform. On Claude Models on Google Cloud, both Anthropic managed and Google managed, requests set `speed: "fast"`; Google Cloud sets the prices for the Google managed option. Claude in Microsoft Foundry supports fast mode for deployments hosted on Anthropic and gives it a separate model ID. There, send requests to a `claude-fable-5-2-fast` deployment and leave `speed` out.